The copy block (`.copy-block`) is a component in the artifact style of Anthropic's Small Business plugin for text the owner is meant to paste elsewhere, such as an SEO fix, an email draft or a job post. Its button copies through the Clipboard API and falls back to manual selection if the sandbox blocks it. The style guide says to test this and not assume it always works.

```html
<div class="copy-block">
  <button class="copy-btn" onclick="copyBlock(this)">Copy</button>
  <pre>Add this to your homepage title tag: "Ridgeline Mechanical — Same-Day HVAC Repair, Denver Metro"</pre>
</div>
```